**Q: Where do I see which scopes a token gets when it's minted through a federation rule?**

Look at `oauth_scope` on each entry in `items` from the `anthropic_federation_rules` data source, which is part of the Anthropic Terraform provider. This read-only field holds the OAuth scopes granted on the token minted via that rule. It is a single String with the scopes separated by spaces, not a Terraform list, so a rule granting several scopes reports them together in one value.

```hcl
data "anthropic_federation_rules" "all" {}

output "scopes_by_rule" {
  value = { for r in data.anthropic_federation_rules.all.items : r.id => r.oauth_scope }
}
```

This output maps each rule's tagged `id` to its space-separated scopes.